**Funny thing happened: our retrieval eval for a Claude app scored well on the "no relevant document exists" cases during a run where half the calls crashed. How is that possible?**

Your grader is probably giving "no answer" and "negative answer" the same label. A model asserting a negative, such as "no vulnerabilities found" or, in your case, that nothing relevant exists, has answered. An empty, crashed, truncated or unparseable output is a failure to produce an answer. When both collapse into one label, a runner that errors on every input scores identically to one that carefully found nothing. Make the grader separate the two. Look for this bug in detection, classification and retrieval evals where "none" is a valid answer.